Inference hooks is a Claude Enterprise feature that gives an organization's compliance team a checkpoint in front of Claude. The team can inspect content and enforce policy on it before that content reaches Claude. Three kinds of content are covered: every prompt, every tool call response, and the text of uploaded files. The feature is generally available to Enterprise plans, and the policy check is performed by a server that the organization hosts.